**Claude Science and the problem of scattered research tools**

Claude Science is an Anthropic product that the company describes as the AI workbench for every stage of scientific research. Anthropic explains its purpose with an observation about how scientists work. In Anthropic's account, a scientist's work is spread over dozens of tools, databases and compute environments that are not connected to one another. Each move from one of these to another is a point where time and context are lost. Anthropic calls this burden "toil" and says that Claude Science is built to solve it.

Anthropic presents the product in a webinar titled "Claude Science AMA: How to accelerate scientific discovery," which is offered on demand. The session is led by the Claude Science product team and has two main formats: live demos, and an open Q&A on how to accelerate scientific discovery.

Anthropic lists three things that a viewer will learn from the webinar. The first is the reasoning behind the product, meaning why Anthropic built Claude Science and which problems it solves for scientists. The second comes through live demos of how Claude accelerates scientific discovery. The third is practical and concerns what it takes to get started, with tutorials and best practices. These topics run from the motivation for Claude Science, through demonstrations, to a scientist's first steps with it.